**Welcome note for people joining our Claude editing workflow**

Our internal assistant calls `claude-opus-5-6` through the Messages API and gives it the text editor tool (`str_replace_based_edit_tool`, type `text_editor_20250728`). With that tool Claude views and changes text files directly, and our application carries out each command. Here is what we ask of you, in the order it comes up.

**Say what is wrong.** Name the files to examine or the issue to address, because clear context helps Claude identify the right files and make appropriate changes. "Can you fix my code?" gives little to go on. A better request reads: "There's a syntax error in my primes.py file that prevents it from running. Can you fix it?"

**Say where it is.** Spell out the file path when it is needed, and especially when your task touches several files or files in different directories. Compare "Review my helper file" with "Can you check my utils/helpers.py file for any performance issues?" The second one leaves no doubt about the directory or the file.

**Know where the copies live.** Backups are our application's job: it copies files before Claude is allowed to edit them, which matters most for important or production code. The backup directory sits outside every directory that Claude can edit. If you add a new project folder to the editable set, confirm that it doesn't contain the backup directory.

**Check the result.** Once Claude has changed a file, verify the change. Run the tests, or confirm some other way that the code still works as expected, before you merge anything.